Before placing a secret in a tool result, a tool definition, a system prompt, or any other text added to a customer's Claude requests, a platform should check who holds the bucket. If the customer holds it and sends requests, the secret should stay out. The customer might work out the added text even if no request ever leads to a Safety Case for their team to review. Enterprise Frontier Safeguards (EFS) attaches this warning to customer-held buckets.